Some agent tasks must be able to reach every earlier detail, because they require a full audit trail. A summary cannot give them that, since it compresses or omits part of what happened. Such tasks are a poor match for SDK-based context compaction, the Claude Agent Python SDK feature that the `compaction_control` parameter configures and that trades history for a summary when tokens exceed a threshold. The warning comes from a Claude Cookbook tutorial published November 24, 2025, which treats the SDK approach as useful for older models and steers Opus 4.6 toward server-side compaction.